Assigning 577 code repositories to business domains and owners was a task that etoro's software architects needed done, and they gave it to their agent. According to Anthropic's customer case study on etoro, the work had three parts: the agent produced the mapping, it built a program to verify the mapping, and it sent a message to each architect asking for a review of the results. The agent belongs to etoro's internal fleet, which the trading and investing company built on Claude Code.